Mode 4 (Update) is the mode of the integration-management skill, part of Anthropic's corporate-legal plugin in the claude-for-legal repository, that changes entries in the post-closing integration tracker. It is run with this command:

```
/corporate-legal:integration-management --update [--deal [code]]
```

The mode accepts changes in two ways. In a manual update, the attorney tells Claude what changed. In an upload update, a status document is provided and Claude is instructed to parse it and update the tracker from its contents.